**I'm guessing I can't assume one set of scopes covers every Zoom Users API call, and that I should look each one up before I write code. Is that right?**

Yes, that matches the guidance in the Zoom plugin's Users API reference, part of Anthropic's knowledge-work-plugins repository. The reference says that Zoom scope names are defined per operation and that they frequently use granular scope names. Its endpoint tables show only the method, path, summary and operation ID, with no scope column. For the exact scopes, it tells developers to check the Zoom API Hub operation page before implementation. If you plan to call both `userCreate` and `groupCreate`, for instance, look up the API Hub page for each one separately.